A research group's administrator sees the judge's closing reply from a `/math-proof:siege` run marked as proved, yet a colleague says the conjecture turned out false. Both can be right.

The FINALIZE BRIEF of this skill, part of the math-proof Claude Code plugin, has the judge (the sub-agent directing the attempt) reply in under 200 words. The first line begins exactly with one of these:

```
MAIN CLAIM: PROVED
MAIN CLAIM: NOT PROVED
```

On the same line come a dash and the main claim in one clause, and after that the Status paragraph. The opening words give the Status section's verdict on the main claim of `proof.md`. PROVED means the document's main result is complete, and that result may be a proof or a disproof of the claim.